**Our logs mix all kinds of Managed Agents IDs. What does a vault ID look like, and what do I pass in PHP to get one?**

Vault IDs begin with `vlt_`, as in `vlt_01ABC...`. A vault is where Claude Managed Agents keeps credentials, and the Anthropic PHP SDK creates one through the beta call `$client->beta->vaults->create`. The call accepts a `displayName` string and a `metadata` array, and it returns the vault object. A vault can stand for a single end user of your product: put the person's name in `displayName` and your own identifier for them in `metadata`.

```php
$vault = $client->beta->vaults->create(
    displayName: 'Alice',
    metadata: ['external_user_id' => 'usr_abc123'],
);
echo $vault->id . "\n"; // "vlt_01ABC..."
```